**Q: What role does MCP play at TELUS?**

MCP, the Model Context Protocol, enables Claude to connect TELUS business systems that were previously incompatible. According to Anthropic's customer story, this eliminates the complex integration work that would have made the AI solutions built by TELUS team members impossible. The story credits MCP with powering, in part, the scale of that grassroots innovation.

Justin Watts, Distinguished Engineer at TELUS, described MCP as "the most transformative technology to impact TELUS in decades." The context is a company that runs hundreds of specialized and vastly different technology systems. Watts said that before generative AI, linking them took custom integrations that were prohibitively expensive and time-consuming.